*From a backend developer:* Our app uses custom Agent Skills purely through the Claude API. What protects us if someone slips something nasty into one?

**Answer:** Your own process does. Anything uploaded to the Skills API at `/v1/skills` skips the malicious-content scan, whether it arrives by an API call or through the Claude Console. The automated scanner that Claude Enterprise offers works only on Skills in claude.ai and Claude Cowork.

For an API deployment, rely on two safeguards. The first is the manual review checklist: before deployment, a reviewer reads every file in the Skill, runs its scripts in a sandbox, and checks for adversarial instructions, network calls, hardcoded credentials, and exfiltration patterns. The second is version pinning for the Skills you deploy.